Legacy ZDR workspaces get Cyber Verification Program access only when the organization has a data retention exemption that covers the program. The exemption is Anthropic's authorization to use Claude Fable or Claude Mythos models under Legacy ZDR. A workspace's history doesn't change the rule. One that was moved to Legacy ZDR from Enterprise Frontier Safeguards (EFS, the beta offering that keeps stored prompts and responses in the organization's own cloud account) has no program access without such an exemption.